**Are Claude structured outputs covered by zero data retention?**

Yes, with qualifications. Structured outputs, which make Claude's responses follow your JSON schema on `/v1/messages`, are eligible for zero data retention (ZDR). The status is qualified, and restrictions apply to Covered Models.

Prompts and responses are processed with ZDR and aren't kept beyond the API response, apart from two kinds of case. One is when a model has its own data retention requirements that apply. The other is when retention is needed to comply with law or to combat misuse.

The schema is handled separately from your messages. It's temporarily cached for up to 24 hours since it was last used.